**Questions and answers: building advisor technology around Claude**

Anthropic's announcement of Claude for Financial Advisors, a suite of connectors and workflow skills for advisors, includes quotes from firms that build technology for advisors.

*How does Dynasty describe its place between Anthropic and the advisor?*
It said: "Anthropic is the engine, Dynasty is the plane, and the advisor is always the pilot." Dynasty builds the plane, in its words, so that advisors can fly it "without ever touching the machinery underneath." What advisors receive, according to Dynasty, is their time back and not another dashboard.

*What does Zocks say its collaboration with Claude adds?*
Zocks is an AI meeting assistant for financial advisors. Mark Gilbert, its CEO and Co-founder, said that good advice depends on knowing what is going on in a client's life, "not just what's in their accounts." He said the expanded collaboration brings together data and personal client context that used to be fragmented across sources and systems. Enterprise firms, he added, gain greater flexibility to build AI workflows around the way their advisors work.

*Has any firm reported a change in how it develops software?*
One quoted firm has Claude and Zocks integrated directly into its stack. Discussing those integrations, it said that MCPs are fundamentally changing how it builds technology for advisors. Problems that once took months of configuration and dependence on outside partners "can increasingly be solved by our own development team," the firm said, which lets it adapt the technology to advisors instead of asking advisors to adapt to the technology.